A CA used for an Anthropic MCP tunnel has to meet the tunnel's certificate requirements no matter what a distro's `openssl.cnf` sets by default. Passing the extensions explicitly with `-addext` achieves this: `basicConstraints=critical,CA:TRUE`, `keyUsage=critical,keyCertSign,cRLSign` and `subjectKeyIdentifier=hash`. They are added to `openssl req -x509 -newkey rsa:2048 -nodes`, which yields a self-signed CA named `/CN=mcp-tunnel-ca` that lasts 3650 days. The mcp-tunnels plugin's `/create-docker-mcp-tunnel` command creates its CA this way.